**`MetaObject` in MCP**

`MetaObject` is the type for the contents of a `_meta` field in the Model Context Protocol (MCP) 2026-07-28 schema. Clients and servers both use `_meta` to attach additional metadata to their interactions.

```typescript
MetaObject: Record<string, unknown>
```

Not every key is free to use. MCP reserves certain key names for protocol-level metadata, and implementations MUST NOT make assumptions about the values at those keys. Individual schema definitions may also reserve particular names for purpose-specific metadata, and they declare those names themselves.